**My replay run shows zero broken conversations on Claude Opus 5.5. Can I put that number in the report?**

Not until you have seen the API catch a break on purpose. Preserved thinking binds each `thinking` block's `signature` to the system prompt, tools and messages that came before it, and editing any of them invalidates the block. A count of zero could mean your harness is clean, but it could also mean the check never ran on those requests. The self-test in the migration probe, `drop_block_probe.py`, settles the question: it sends one deliberately broken conversation and confirms that the API reports the edit. Run it before you trust any prefix-break figure, because without that proof the later numbers can be meaningless.